Turning written text into an audio file through Claude starts with pasting the script and choosing a voice, with 100+ voices to pick from; the audio file then comes back to the user. A suggested opening prompt is "Narrate this paragraph in a calm voice." Both the workflow and that prompt come from the Claude marketplace listing for the Speko plugin.